**Questions from authors of personal Claude Code plugins about sec-default**

sec-default is the security mod built into Claude Code for organizations. Where it is seated, it restricts the `user` tier, in which plugins a person installs run.

*Why did my hooks module not load?* Managed settings may set sec-default's `allowManagedModsOnly` option. A `user`-tier module, whether installed, named with `--plugin-dir` or kept in your mods folder, then stays out at `plugin.register`. The plugin continues past the user tier with `provides.modules` emptied, but a plugin in a dev-mods folder is refused whole.

*Why am I asked about my dev-mods folder?* That is the `forceHotReloadPrompt` option. While it is set, plugins in a session's dev-mods folder are asked about whether or not they have a hooks module, unless a person already said yes to that folder there.

*Why was a call of my registered tool refused?* If sec-default's `tool.list` row omitted the tool from the engine's newest raise, calls to it are refused from any caller. A loop may still hold an older pool, and your own `tool.call` hook would answer before the permission check. Other model calls pass and stay remembered until allowed or until the person's next prompt.

*Can my plugin loosen a verdict at `tool.judge`?* It can only tighten, except for allowing a call it made itself.

*Which environment variables are off limits?* Pinned ones include any that managed settings set in `env` (in any letter case), `CLAUDE_CODE_PROCESS_WRAPPER` where `processWrapper` names a launcher, and those deciding where a model request goes, what signs it and what is merged into its body. Setting or unsetting one is refused by name. Unpinned variables are yours to set.